Custom tools are the fallback for secrets in Claude Managed Agents when a vault `environment_variable` credential (a placeholder in the agent's shell, replaced by the real secret at egress) does not fit. The tool call is executed on your host, where the secret stays. Four cases call for it:

- self-hosted sandboxes, where env-var credentials are not yet supported
- clients that reject the placeholder through local format validation
- secrets that must never leave your infrastructure
- calls that need host-side binaries